**Does `/commercial-legal:customize` overwrite my config the moment I name a new value?**

It isn't meant to. The skill, from the commercial-legal plugin in Anthropic's claude-for-legal repository, gives Claude an ordered procedure in which writing comes last. Claude is to show the setting's current value, ask for the new one, explain what will change downstream, get your confirmation, and only then write it to the config. A separate guardrail limits the work to one change at a time and tells Claude not to re-ask the whole cold-start interview, the first-run conversation that built your profile. After the edit, Claude is told to say that your next output will reflect the change and to ask whether there is anything else.